The `ClaudeForFoundationModels` repository treats the two kinds of outside contribution differently during the beta period. Bug reports are welcome and go through GitHub issues. Pull requests from external contributors are not being accepted. The repository, found at https://github.com/anthropics/ClaudeForFoundationModels, holds Claude for Foundation Models, the Swift package that lets an app use Claude as a server-side model in Apple's Foundation Models framework.